`ping` is one of the event types that can appear in a streamed Claude Messages API response, which is delivered as server-sent events (SSE) when a request sets `"stream": true`. A stream may contain any number of `ping` events, and they can be dispersed throughout the response instead of sitting at one fixed position. On the wire, each one has the SSE event name `ping` and a JSON payload whose `type` matches that name:

```sse
event: ping
data: {"type": "ping"}
```